# Briefing: what is changing in anthropics/claude-plugins-official

**What the repository is.** The GitHub repository anthropics/claude-plugins-official has two roles. It is the home of Anthropic's own plugins for Claude, and it hosts `claude-plugins-official`, a marketplace from which Claude Code users install plugins.

**Where submissions go.** According to the repository's README, all plugins are now submitted at claude.ai/directory/manage. Developers also manage their plugins at that address, and a plugin accepted there is served across Claude products. Third-party developers are told not to open a pull request on the repository, because pull requests to it are not monitored.

**What happens to the marketplace file.** The file `.claude-plugin/marketplace.json` holds the marketplace's entries. It is being phased out for third-party plugins, and over time it will be reduced to Anthropic's own plugins. The README describes this as a change in progress, so the reduction is gradual and not yet finished.

**What the repository's checks cover.** The checks apply to plugin folders stored in anthropics/claude-plugins-official itself. A plugin hosted in another repository falls outside them. For Anthropic's own plugins, which sit in the `/plugins` folder, coverage does not depend on the marketplace file: every folder in `/plugins` is checked on each pull request, whether or not `marketplace.json` lists it.

**Summary by audience.**

- An outside developer with a new plugin submits it at claude.ai/directory/manage.
- A third-party developer whose plugin has an entry in `marketplace.json` should note that the file is being narrowed to Anthropic's plugins.
- An Anthropic team member working in `/plugins` has that folder checked on every pull request, listed or unlisted.